**Why a backgrounded process's output stops at 64 KB**

Up to 64 KB of further output is logged, and the remainder dropped, when a background process outlives the hook that launched it without redirecting its output. Its writes fail outright once the orchestrator, the process that runs the hook, has exited. This applies to the `spawn-runner` hook that starts on-demand runners in Claude Code self-hosted environments, a public beta for Team and Enterprise plans. The first sign arrives roughly one second after the hook finishes: `exited, but a process it started still has the hook's stdout or stderr open`. The captured lines follow under `[runner:hook:spawn-runner:after-exit jti=<order id>]`.